A Claude Tag Bundle is a named set of access that Claude can use in a Slack channel or a Slack workspace. Five kinds of access make up a Bundle: connectors, Plugins, repositories, credentials, and domains. In the Claude API, Bundles belong to the beta organization API, where a Bundle is represented by the `BetaClaudeTagBundle` object and is identified by a string that starts with `capp_`.